After an upgrade, a developer who builds multi-agent workflows in Claude Code finds that her notes on picking up an earlier helper agent no longer match the tool. She wants the helper to carry on from where it stopped.

The change came in Claude Code 2.1.77, where the Agent tool stopped accepting a `resume` parameter. A previously spawned agent is now continued by sending it a message, addressed by its ID:

```
SendMessage({to: agentId})
```

A stopped agent is no obstacle. In the same release, `SendMessage` began auto-resuming stopped agents in the background, where it had previously returned an error. She replaces each mention of `resume` in her notes with the `SendMessage` call.